**Who decides which MCP tools a session may call in Claude Managed Agents on Amazon Bedrock? I assumed it came down to the credentials my app signs requests with.**

Two other things control that access: the session's IAM role and the gateway's own authorization. The session's role is the IAM role that the session runs as, and it needs different permissions from the role that signs your requests.

The gateway in question is Amazon Bedrock AgentCore Gateway. In the Claude Managed Agents beta on Amazon Bedrock, it is the AWS service that supplies agents with their MCP tools. Those tools include AWS's Web Search Tool, which AWS describes on its "Add tools and skills" page. If an agent can't reach a gateway tool, examine both the session's role and the gateway's authorization.